Executable code can be part of the packages that people add to Claude to teach it specialized workflows. For that reason, anything obtained from an outside party deserves a read-through before its first use, so the person adding it knows what it will do, and only trusted sources should be used at all. This guidance applies to custom Skills, the category that users and organizations create rather than Anthropic.